Each of AWS and Google Cloud hosts two Claude offerings, and they price geography differently. Amazon Bedrock and Claude Models on Google Cloud (Google managed) are partner-operated and have their own regional pricing. Claude Platform on AWS and Claude Models on Google Cloud (Anthropic managed) follow the same rule as the first-party Claude API: on Claude 4.6 and later models, US-only inference costs 1.1x the standard rate and global routing costs the standard rate. That rule is Anthropic's data residency pricing for the `inference_geo` parameter.